**Recognizing an enrollment URL response**

A JSON body whose `type` is `enrollment_url`, with a link and an RFC 3339 expiry beside it, is a `BetaUserProfileEnrollmentURL` object:

```json
{
  "expires_at": "2026-03-15T10:15:00Z",
  "type": "enrollment_url",
  "url": "https://platform.claude.com/user-profiles/enrollment/M3J0bGJxZ2ppMnptbnB1"
}
```

This is what a 200 response from the Create Enrollment URL endpoint of the beta User Profiles API looks like. The link, valid until the time shown, sends a user profile's end customer to the Verification Portal from Claude Platform on AWS. Developers on the Claude API create an action URL instead of calling that endpoint.